**Approving an MCP skill until its files change**

To stop being asked about an MCP skill in the Claude Code terminal (v2.1.331 or newer), you can approve the skill as it currently stands. After that, Claude loads it with neither the prompt nor the auto mode classifier involved, and this lasts only until the skill's files change; plan mode may still prompt you. If you change your mind, open `/permissions` and delete the approval's rule. The choice to select, when the prompt offers it, is **Allow this version**.